**Odd one: I can list local sessions fine, but fetching their transcripts returns 503. Our org uses its own encryption key. Related?**

It can be. When an organization's customer-managed encryption key cannot currently be used, Anthropic's Compliance API does not return local session transcript content. Those requests fail with 503 Service Unavailable. Session metadata is still listed during that time, which matches the split you describe: the listing works while the transcript requests fail.

Local sessions are the ones that run on users' machines. If you see this pattern, check whether your customer-managed key is usable right now. In your export pipeline, don't mark a session as exported just because it appeared in the list, since its transcript content may not have been retrieved.